Pressing Tab over and over, a museum educator keeps landing on her slide as a whole and never on the photo caption she wants to reach. She's working in Claude Slides, the presentation template for Claude artifacts, available on all plans.

The slide is a single Tab stop, and its objects sit inside it. She should Tab to the slide and press Return (Enter on Windows) to go in. From there, Tab and Shift+Tab move between objects, Tab doesn't leave the slide, and Home and End jump to the first and last object. If the caption belongs to a group, which holds its own objects in the same way, Return on the group moves inside it. Shift+Return (Shift+Enter on Windows) goes up one level from inside a group, and Escape goes back out to the slide.